**The Claude SDKs are MIT licensed, right?**

I keep a list of our dependencies and their licenses, and I have the Claude SDK and the `ant` CLI both down as MIT. We're upgrading to API version `2026-10-21`. Can I leave those rows alone?

**Answer:** Those rows need an update once you upgrade. Beginning with the first versions that use API version `2026-10-21`, the SDKs and the `ant` CLI are licensed under the Apache License, Version 2.0. For example, that means version 2.0.0 of the CLI and version 2.0.0 of the Python `anthropic` package. Earlier versions stay under the MIT License, so your entries are accurate for what you run today. The license switch itself calls for no code changes.